Before launching a genealogy research assistant, a small team compares models. Users paste in census records and family letters for weeks within a single conversation, so the team wants the API itself to condense older material as the input grows.

That capability is compaction, a beta feature of the Claude API that summarizes earlier context server-side once input tokens reach a trigger (150K by default). It depends on the model, so it belongs in the comparison. Compaction is supported on:

- Fable / Mythos 5, 5.1 and 5.2
- Opus 4.6 and later
- Sonnet 4.6 and later

Both `claude-opus-5-6` and `claude-sonnet-5-6` fall within those ranges, as does `claude-fable-5-2`. Opus and Sonnet versions older than 4.6 fall outside them, and no Haiku model appears on the list. On any supported model, the assistant must send the returned `compaction` block back in later requests.